**A member can't tag a standalone chat yet: who fixes it?**

Tagging a chat or session that lies outside a claude.ai project depends on an owner's action first. The owner picks **Optional** or **Required** for the tag, and either choice lets members add it. The control is named **Chats and sessions** and sits on the claude.ai tags page (`claude.ai/admin-settings/tags`). Eligible Claude Enterprise organizations need such a tag for the beta Usage and Cost Analytics API reports that count chat and session tags.